**`subscription_started` (Claude Compliance API activity)**

`subscription_started` is an activity type in the Compliance API feed returned by `GET /v1/compliance/activities`. It records that a new subscription was created, on either the Team or the Enterprise plan. The `SubscriptionStarted` object can carry three details about the purchase: `plan_type`, a string naming the type of subscription started (for example team or enterprise); `seat_count`, the number of seats purchased; and `billing_interval`, a string. All three fields are optional and nullable, so code that reads them has to handle a missing or null value.